**Sometimes the first content block of my MCP connector response isn't text, sometimes it is. How do I parse this reliably?**

Select blocks by their `type` field and ignore their position. With the `mcp-client-2026-09-15` or `mcp-client-2026-11-21` beta header, a Claude Messages API response starts with `mcp_tool_listing` blocks whenever the API asked an MCP server for its tools. When the toolset is pinned, the API does not ask and that server's block is absent. That means `content[0]` can be a different kind of block from one response to the next. In the Python SDK, where `response` came from `client.beta.messages.create`:

```python
listings = [block for block in response.content if block.type == "mcp_tool_listing"]
results = [block for block in response.content if block.type == "mcp_tool_result"]
```

The same filter works for `mcp_tool_use` blocks, which record Claude's tool calls.